**Q: A customer hasn't paid us. If I use the claude-for-legal demand letter skill with no template of my own, how is the letter laid out?**

With no seed doc (your own template document) on file, the /demand-draft skill in Anthropic's litigation-legal plugin uses its payment demand skeleton, which has seven parts:

1. Parties and relationship context, in one paragraph
2. Facts: the obligation and its source (contract section, invoice or order), with dates
3. The default: what is owed, when it was due, and what happened or didn't
4. The demand: specific amount, deadline and method of payment
5. Consequences: referral to counsel, interest, fees, collections, litigation
6. A preservation notice, if relevant
7. Signature block

The skill permits deviation when the facts require it.